What separated the April 2025 and July 2025 releases of Claude's file-editing tool was small: some issue fixes and an optional setting for truncating views of large files. That setting is `max_characters`, and it is compatible only with the July version and later ones, so it cannot be used with `text_editor_20250429`. Anthropic shipped the newer release on July 28, 2025, leaving everything else as it had been in April. The July release of the text editor tool is identified as `text_editor_20250728`.